Looking up calendars and events from Claude on a Mac is covered by two tools, list_calendars and list_events. The same tool set also contains start_convo, share_icloud and manage_capabilities. These five names belong to the MCP server of Airmail, the macOS email client whose plugin, also called Airmail, appears in the Claude marketplace.